A 403 on a Claude Compliance API delete in the new projects experience is not proof that the project survives. Two such responses can be returned after an earlier call already deleted the project: the one with error code `organization_compliance_restricted`, and the one with no error code, whose message can begin `Your API key can delete this kind of`. Whether the project is gone has to be checked separately.